The dropped-stream deadlock in Claude Managed Agents unfolds in four steps. The client disconnects while an `agent.tool_use`, `agent.mcp_tool_use` or `agent.custom_tool_use` event is pending resolution. The session idles. The client reconnects. Because the SSE (server-sent events) stream has no replay, the client never resolves the call. To prevent it, make these requests in this order on every connect and reconnect:

```
GET /v1/sessions/{id}/events/stream
GET /v1/sessions/{id}/events
```

Then dedupe the combined events by event ID, and only after that proceed.